**Running Claude on a GitHub event with no mention**

Some jobs should start by themselves, such as a review that begins when a pull request opens. The Claude Code GitHub Action handles these by taking its instructions from the workflow's `prompt` input rather than waiting for a trigger phrase. Skipping the mention doesn't skip the actor checks, which are still run before Claude starts. If you want output on the issue or PR, tell Claude so in the prompt and make sure a tool capable of posting is available to it. This way of running is called automation mode.